Every time Marcus rewords the instructions behind his travel agency's itinerary generator, he reads five outputs by eye and guesses whether the change helped. His colleagues often disagree with his guess, and nobody has numbers.

Marcus needs to learn to test prompts systematically, which is the subject of the "Prompt evaluation" section in the Claude Academy course "Building with the Claude API" (academy.claude.com). An "eval" is short for an evaluation. The section has six lessons: Prompt evaluation, A typical eval workflow, Generating test datasets, Running the eval, Model based grading and Code based grading.

He can begin with the introduction and the typical workflow, and then study how test datasets are generated and how the eval is run. The last two lessons cover the two grading approaches, one based on a model and one based on code. The section ends with a quiz on prompt evaluation.